Cutting down on trial and error was the stated reason agents asked for better tool documentation in the Claude Cookbook's "Tool evaluation" sample report (September 2025, agent model set to `claude-sonnet-4-6`). After guessing at exponentiation syntax and function support in an undescribed calculator, they proposed that a tool's description spell out what syntax it accepts, which libraries and functions exist, and where its limits are, with worked examples of valid operations. These recommendations appear under the Feedback heading of the task entries.